**`name` and `displayName` on a Claude Code plugin**

A Claude Code plugin's `name` is its identifier. Users reference it in the `enabledPlugins` and `pluginConfigs` settings keys and in `/plugin install`, which means changing it breaks every existing install. `displayName`, set in `plugin.json`, controls the label users see in `/plugin`. Setting it while keeping `name` unchanged relabels the plugin and breaks nothing.

```json
{ "name": "code-formatter", "displayName": "Code Formatter" }
```